**Finding the limit that an approval created**

After approving a member's request for a higher usage credit cap, a script can read the new limit directly from the reply. The reply reports the written record's `spl_` ID, its user `scope`, and its `amount`, `currency` and `period`. In the Claude Enterprise Admin API these values arrive nested under `spend_limit`, inside the `spend_limit_increase_request` object whose `status` now reads `"approved"`. That object is what `POST /v1/organizations/spend_limit_increase_requests/{spend_limit_increase_request_id}/approve` returns. Enterprise organizations with usage credits enabled can use this API during its public beta.